Feature lockdown is the IAM policy to pick on Claude Platform on AWS when a single workspace processes Zero Data Retention (ZDR) data that must not persist server-side, yet applications still need synchronous inference there. It denies `CreateBatchInference` and `CreateFile` on that workspace's ARN alone. Two limits matter. The policy grants nothing, so an Allow policy has to accompany it. It also leaves the other file and batch actions undenied unless they are added to the list.